**Worked Example: A Runway Question for the Chief of Staff Agent**

Suppose that someone asks the example Chief of Staff agent, from the Claude Agent SDK recipes in Anthropic's claude-cookbooks repository, how long the sample company TechStart Inc can operate on its cash. The agent's CLAUDE.md context file points to several resources for such a question.

One is the simple_calculation.py script, which takes a total runway followed by a monthly burn, meaning the cash spent each month:

```bash
python scripts/simple_calculation.py <total_runway> <monthly_burn>
```

TechStart's sample financial snapshot shows $10M cash in bank and a monthly burn rate of about $500,000. The example call in the CLAUDE.md uses matching numbers:

```bash
python scripts/simple_calculation.py 10000000 500000
```

The output comes back as JSON. Its `runway_months` field is the one that bears on the question of how long the money lasts, and the same object also carries `monthly_burn`, `total_runway_dollars`, `quarterly_burn` and `burn_rate_daily`.

A follow-up question might need more than those five fields. The CLAUDE.md reminds the agent that, as Chief of Staff, it can reach financial data kept in the `financial_data/` directory. It also tells the agent that specialized analysis can be delegated to its subagents, the helper agents it has available, and it names two of them: financial-analyst and recruiter.